# Design note: how user-level and project rules differ in Claude Code

Claude Code has two sets of rules, both made of markdown instruction files. Project rules live in a project's `.claude/rules/` directory. User-level rules are personal and reach every project on the machine.

## Location

User-level rules normally sit in `~/.claude/rules/`. Setting `CLAUDE_CONFIG_DIR` moves their home to `$CLAUDE_CONFIG_DIR/rules/`. Someone who sets the variable and wants to keep existing rules makes that `rules/` folder a symlink to `~/.claude/rules`.

## What `paths` is measured from

Either kind of rule can carry a `paths` frontmatter field, a set of glob patterns that limits it to matching files. Every pattern resolves against a base directory, and the base depends on the kind:

| Rule | Base directory |
| - | - |
| Project | The directory that holds the rule's `.claude` folder |
| User-level | The session's primary working directory |

A project rule in `shop/.claude/rules/` with the pattern `lib/**/*.ts` therefore refers to `shop/lib/`. The same pattern in a user-level rule refers to `lib/` under the session's primary working directory.

Sibling git worktrees need attention for path-scoped rules. To have those rules load for files in a sibling worktree, either start Claude Code in that worktree or use `/cd` to move the session there.

## Order and conflicts

User-level rules load before project rules, which places a project rule later in Claude's context. That ordering isn't an override in either direction. If a personal rule asks for tabs and a project rule asks for spaces, Claude may follow either instruction, so the two sets have to be kept consistent.